The `activity_types[]=compliance_api_accessed` filter narrows a Compliance API Activity Feed query to records of calls made to the Compliance API itself. Most such calls emit one. Feed them into your security information and event management (SIEM) system with the other activity types to log who queried compliance data and when. In your client, read `actor.api_key_id` on each activity whose `actor.type` is `api_actor`; it identifies the Compliance Access Key or Admin API key involved. Certain calls, successful ones included, leave no activity, so a gap is not evidence that nobody queried the data.